An online classroom platform has Claude test student packages, several at a time. The developer spawns loose threads and then can't tell which finished job answers which tool call.

A Python async tool loop, which calls the Claude Messages API directly and runs slow tools in the background, can solve this with two dicts. It starts work with `executor.submit` on a `futures.ThreadPoolExecutor()` and stores each future under the call's `tool_use_id`. A second dict keeps an identifying input, here the package name:

```python
from concurrent import futures

executor = futures.ThreadPoolExecutor()
running: dict[str, futures.Future[str]] = {}
packages: dict[str, str] = {}

# when a call starts; run_tests is the slow function
packages[tool_use_id] = package
running[tool_use_id] = executor.submit(run_tests, package)
```

The key gives her the ID for the final `tool_result`. The stored name goes in the result if the call fails or she stops it.